**A new Google Cloud project turns down the bucket or a grant**

Ten minutes of waiting followed by another apply is the remedy when a new Google Cloud project refuses a grant or the bucket during customer-owned storage setup for Enterprise Frontier Safeguards (beta). A broader fallback covers failures of the Terraform apply, or of the Claude Console's **Test setup** check, that match no specific documented fix. Return to the folder you used before, keep every value unchanged, and repeat `terraform apply`.